A Slack bot at an event-planning company posts the team's Claude ceilings each morning, with a friendly heading above each block. It prints the model rows correctly and then crashes on the batch row because the heading field is missing.

Each entry from the Rate Limits API has a `group` object that identifies its rate limit group. Two fields are always present: `type`, one of the `group_type` values, and `id`, an opaque identifier with the `rlg_` prefix. `display_name` appears only on `model_group` entries, so the batch entry has none:

```json
{ "type": "batch", "id": "rlg_01Wn3pBz6kCg9vHtQ7mLxD5a" }
```

The bot should fall back to `type` as the heading in that case. Where `display_name` exists, it is Anthropic's current label for the group, such as `Claude Sonnet 4.x`. It is for display only and might change, so the bot's logic shouldn't depend on it.